`from anthropic import AnthropicFoundry` is the import that starts a Python API-key call to Claude in Microsoft Foundry. You construct the client with a key and a resource name, send a message, and read `message.content`:

```python
import os
from anthropic import AnthropicFoundry

client = AnthropicFoundry(
    api_key=os.environ.get("ANTHROPIC_FOUNDRY_API_KEY"),
    resource="example-resource",
)

message = client.messages.create(
    model="claude-opus-5-6",
    max_tokens=1024,
    messages=[{"role": "user", "content": "Hello!"}],
)
print(message.content)
```

Swap `example-resource` for your own resource name. If the Claude Opus 5.6 deployment has a custom name, pass that name as `model` in place of the model ID.